Public review pages paginate some reviews out of sight, while a downloaded file holds them all with full text, reviewer name, date and rating. That is why Claude is instructed to request an export from the owner on the first run of the review-reputation skill, part of Anthropic's Small Business plugin. According to the skill, owners can download their reviews from Google Business Profile and from Yelp, and this export is its preferred way to get public reviews.